**Decision guide: what did my Claude Code hook do?**

After Claude Code runs a hook (a shell command tied to a lifecycle event), press `Ctrl+O` to open the transcript view and match what you find against this table.

| What the transcript shows | What it means |
|---|---|
| Your hook's `systemMessage` text | Success, on events that display that text |
| A `Stop hook says` line | Success, showing a `Stop` hook's `additionalContext` field |
| A message such as `Blocked: rm commands are not allowed` | Blocking error, with the message that came with the block |
| `PreToolUse:<tool> hook failed`, with your hook's stderr under it | Non-blocking error: the hook did not stop the tool call |

**If you see nothing,** the outcome is still open. A block produces no message on a few events, such as `ConfigChange` and `Elicitation`. A failure of a synchronous command hook produces no notice on some events, such as `Notification`. To confirm that the hook ran, check for the effect it should have had, like a reformatted file.

**If you need execution details,** go to the debug log, and pick the route by where you are:

- *Before starting a session:* run `claude --debug-file /tmp/claude.log` so the log goes to a known path, then run `tail -f /tmp/claude.log` in another terminal.
- *In a session started without that flag:* run `/debug`, which enables logging mid-session and lets you find the log path.